**A sudden traffic jump, a monthly cap, a Claude Code limit**

Launching a large job can make an organization's Claude API usage spike, and ramp limits may reject requests even though no rate limit has been crossed. Spending up to the usage tier's monthly cap also gets requests rejected, and reaching a spend limit on the Claude Code workspace can too. An ordinary rate limit does the same. What these cases share is the response: HTTP 429, typed `rate_limit_error`.